**Q: Setting up my first agent in Claude Managed Agents, and it needs to read web pages. What's the step for enabling that?**

Add the agent toolset, and you're finished. Web fetch, the tool that lets Claude retrieve the full content of webpages and PDF documents, is part of that toolset in Managed Agents and is on by default once the toolset is added. No separate enabling step exists for it.

The condition matters: the default applies after the agent toolset has been added. This differs from the Messages API, where you add a `web_fetch` tool to the request's `tools`. If you later want limits in Managed Agents, domain lists (with no paths) and `max_content_tokens` go on the toolset's `web_fetch` entry. The `max_uses`, `citations` and `cache_control` settings are not available there.